The **Analytics** page in the Claude for Government tenant admin portal (in beta) agrees with the Analytics API. For the same UTC days, an organization's requests, tokens, and any estimated spend on the page match that organization's Analytics API totals. The **Analytics** page in the organization admin portal is a separate page, and it can show different figures.